**Normally I do `params.add_message(message)` after every Claude reply and move on. Is that still safe in Rust once server-side fallbacks are enabled?**

Only after a cleanup step. With the refusal fallbacks beta (`server-side-fallback-2026-07-01`), a reply can contain a `fallback` block, and any thinking or tool calls ahead of it were produced by the model that refused. In the Claude API Rust SDK, handle such a reply in this order:

1. Look through `message.content` for the block where `block.kind() == "fallback"`.
2. Delete the thinking blocks and tool calls that come before it.
3. Leave the `fallback` block where it is.
4. Then call `add_message()` to continue the conversation, or `tool_uses()` to get the tools to run.

The order matters for both methods, so the removal comes first in a chat loop and in a tool loop alike.